**Q: My agent figured out a user's preferences yesterday, but today's session acts like it never met them. Is that a bug in Claude Managed Agents?**

That is the default behavior. In Claude Managed Agents, a session can't see what the agent learned in earlier sessions unless you give it somewhere persistent to keep that knowledge. The feature for this is the memory store, currently in public beta. A memory store is a collection of small text documents that persists across sessions and is scoped to your workspace. When the agent writes the user's preferences into a store during one session, a later session that has the same store attached can read them. Per-user preferences and project context are typical contents.